**Quick check: gateway target `tickets`, tool `search_tickets`. I wrote `tickets__search_tickets` in the toolset config. Right?**

You're one underscore short. AgentCore Gateway joins the target (what sits behind the gateway) and the tool with three underscores:

```text
tickets___search_tickets
```

Exactness counts in Claude Managed Agents on Amazon Bedrock (beta), because an entry in an MCP toolset's `configs` (C#, Go: `Configs`) applies only when it has the tool's exact gateway name. The two-underscore form doesn't match this tool, and neither does the bare `search_tickets`. You won't get an error for a name that matches no tool. The real tool just follows the toolset's `default_config`, so copy the name from the gateway's tool list.